**Delivering a yes or no to an agent that is waiting on a tool**

Three values make up a permission decision in a Claude Managed Agents session: an event type, the ID of the tool-use event being decided, and a verdict of `"allow"` or `"deny"`. In the Python SDK they travel as one dictionary inside the `events` list of `sessions.events.send`, where `sessions` is `AsyncAnthropic(max_retries=10).beta.sessions`. The event type is `user.tool_confirmation`. Unattended runs should refuse paused calls, and blanket approval of all of them is never right. Permission policies on custom tools need `anthropic` 2.19.0 or later.

```python
await sessions.events.send(session.id, events=[
    {"type": "user.tool_confirmation", "tool_use_id": call.id, "result": "deny"}
])
```